**Q: I want the RBAC roles for one particular connector. Is `organization().rbac_roles().list` the call for that in Rust?**

That one calls a different endpoint. In the Anthropic Rust SDK, `client.beta().organization().rbac_roles().list(RbacRoleListParams)` sends `GET /v1/organizations/rbac_roles` and returns `Page<BetaRbacRole>`.

To list a connector's RBAC (role-based access control) roles, go through the connectors accessor: `client.beta().organization().connectors().rbac_roles().list(RbacRoleListParams)`. This beta method sends `GET /v1/organizations/connectors/{connector_id}/rbac_roles` and returns `Page<BetaConnectorRbacRole>`. The params struct carries the same name in both calls, while the paths and item types differ.

```rust
// params: RbacRoleListParams
// returns Page<BetaConnectorRbacRole>
client.beta().organization().connectors().rbac_roles().list(params).await
```